A session with no Claude Platform docs MCP server tools can still read current Claude API documentation, and so can a session in which a call to `search_docs` or another of that server's tools has just failed. The agent requests the page directly with a web fetch tool or with `curl`, and it makes the attempt instead of presuming that access is blocked. The response is Markdown when the platform.claude.com docs URL ends in `.md`.

```bash
curl https://platform.claude.com/docs/en/about-claude/models/overview.md
```